**Adding a comment in Claude Docs without a mouse: what are the keys?**

Select the text first, then press Cmd+Option+M (Ctrl+Alt+M on Windows). The "Add a comment" box opens with focus already inside it. Type your comment, using Shift+Return for a line break and @ to mention someone. Return posts it, and focus moves to the comment you just created. Should you change your mind, press Escape while you're in the box. That throws away the draft and puts you back in the doc's text with the same selection still in place.